Window sharing in quick entry, a Claude Desktop feature for macOS 12 or later, attaches the contents of an application window to a message for Claude. Open quick entry by double-tapping Option, the default shortcut once enabled, and click the application window. Then add any further context or questions and send the message. The macOS Screen recording permission is required for sharing windows.